**Machines that shouldn't rely on `inferenceIdpOidc`**

`inferenceIdpOidc` enables company-account sign-in to an LLM gateway in Claude Code, but it doesn't suit every machine. It should be omitted on CI runners, self-hosted runners, and other machines where nobody can sign in, and CI runners get a credential in its place. Claude Code versions before v2.1.347 ignore the setting, so machines on those versions keep the credential they use now, such as an `apiKeyHelper` command, until they update.